**Summary cards in the tres-asset-balance-validation report**

Summary cards are the first part of the report that the tres-asset-balance-validation skill (TRES Finance plugin for Claude Code) renders after comparing TRES Finance balances with DeBank. They show the number of wallets checked and assets compared, the counts of matched, minor, major, missing, untracked and position assets, and the match rate as a percentage. In this skill's terms, a match is a delta under 1%, minor is 1–10%, and major is over 10%.